A platform engineer at a logistics firm was asked whether the team could stand up Anthropic's gateway on the company's Google Cloud account, and whether the published files could go straight into production. The files she found live in the `examples/gateway/gcp` directory of the anthropics/claude-code GitHub repository. They are reference deployment artifacts for running Claude Gateway on GCP, with Agent Platform (formerly Vertex AI) as the upstream.

The answer to the production question is in the directory's README: "These files are provided as a working example rather than a supported production deployment. Adapt them to your own environment." She could therefore use them as a starting point that shows a working setup, but she had to plan time to change them for her company's environment and could not report them to her manager as a supported product.